**Q: What should a prompt for a weekly company newsletter in Claude contain?**

Three things. State which week Claude should summarize, point to the channels or topics that matter most to you, and ask for an interactive publication with data visualizations that show data and trends. A short version looks like this:

```
Create a weekly digest for Oct 14-20 for my company.
Pull information from #company-announcements, #product-updates and #leadership in my Slack.
Make it an interactive publication, and include data visualizations where useful.
```

Claude needs access to your workspaces for the request to work, so enable the Slack connector and the Google Drive and Gmail integrations in Settings > Connectors before you send it.